**A score that measures nothing**

An eval can finish normally and report a plausible pass rate that is worthless, because a different model from the one requested served the calls. This is silent model substitution, and other signals may never reveal it. When the provider offers usage or billing records, checking the run's aggregate against them one time adds a second line of evidence. The place where the swap does show is the `model` field returned in the Claude API response.